**Choosing which stream of Claude Code updates to follow**

Two colleagues at a small game studio disagree about updates. Hana wants to move her Claude Code install onto the stable line before a milestone build, while Derek prefers to track the latest line. Hana has been hunting for a place to make that choice.

It lives in `/config`, the settings command typed inside a Claude Code session. Version 2.1.3, dated January 9, 2026, added a release channel toggle there. A release channel is the stream of releases that an install follows, and the toggle offered two values: `stable` and `latest`.

Hana opens Claude Code, types `/config`, finds the release channel toggle and sets it to `stable`. Derek does the same on his machine and picks `latest`. If the toggle is missing, `claude --version` shows whether the install predates 2.1.3.